Having to name a service in every request would be tedious, and Claude removes that step for apps a person has already linked. Someone can describe a task in ordinary words, and if a linked app such as Spotify or Instacart suits that task, Claude can offer it unprompted. Services linked this way are called connected apps. The person has to connect the app first; after that, asking for it by name each time is unnecessary.